A chief of staff at a logistics company has a spreadsheet of every employee and a board meeting next week. The numbers are there, but nobody has turned them into something that shows whether the workforce is growing, shrinking or losing people in one area.

The people-report skill handles this kind of work. It is part of the human-resources plugin in Anthropic's knowledge-work-plugins repository on GitHub, a plugin designed primarily for Cowork, Anthropic's agentic desktop application, which also works in Claude Code. The skill generates headcount, attrition, diversity, or org health reports from HR data, and it analyzes workforce data to surface trends, risks, and opportunities. The chief of staff can install the plugin with two commands:

```bash
claude plugin marketplace add anthropics/knowledge-work-plugins
claude plugin install human-resources@knowledge-work-plugins
```